The case_id is the identifier that names each case handoff memo in the legal-clinic plugin of Anthropic's claude-for-legal GitHub repository. A handoff memo is the end-of-semester document written for each active case and saved as `[case-id].md` in a semester folder under `handoffs/`. The case_id comes from `deadlines.yaml` or from the intake record, and using it keeps the memo's name consistent with the other files for that case.